`inline-tools-2026-09-15` and `mid-conversation-tool-changes-2026-07-01` are the two beta headers that turn on mid-conversation tool changes, the Claude feature for offering or withdrawing tools between turns without breaking the prompt cache. A request needs one of them, and `inline-tools-2026-09-15` is the one to send on a platform that accepts both. The feature is in beta on the same models as mid-conversation system messages, for example `claude-opus-5-6`. In the Python SDK the header goes in `betas` on `client.beta.messages.create`:

```python
betas=["inline-tools-2026-09-15"]
```